**How do I tell whether my eval can afford a separate set of tasks for the last step of a Claude API latency search?**

Count both sides of the split. A measured latency search ends with a final re-run of the chosen results, and those are the numbers that get reported. Tasks are set aside for that re-run only if the set-aside group and the remaining group each keep enough tasks for the percentile you chose in the first decision rule. If either group would fall short, don't split. The re-run then becomes a fresh pass over the same tasks, and the report has to say so. Make this decision up front, together with the decision rules.